**Briefing for engineering teams: Claude Ship, the Messages API rewrite, and the Explore page**

*Pull request handling.* Anthropic introduced Claude Ship, which puts Claude to work on pull requests, the proposed code changes that developers submit for review. With Claude Ship, Claude can do three things: review a pull request, fix it, and approve it. Approval carries a condition, since Claude approves only the pull requests that a team's policy allows. Anthropic summarized the intended workflow in one line: "Open a pull request and get back to building."

*A large rewrite directed by engineers.* The service that handles every Claude Messages API request was migrated from Python to Rust. Arvin Aminpour and Bharat Mediratta, engineers behind the migration, directed Claude through this large-scale Rust rewrite. They discuss how they did it in "Migrating the Messages API from Python to Rust," which is listed among the Perspectives items on the Claude Resources page.

*Reusing what colleagues have made.* Anthropic also announced a new Explore page for Claude artifacts. It helps a team find the artifacts that coworkers share and build on them. The same update includes a public page for ideas.

*Where people fit in each case.* For Claude Ship, the team's policy sets which approvals Claude may give. In the Python-to-Rust migration, two named engineers directed Claude's work. On the Explore page, coworkers supply the shared artifacts that the rest of the team can find and extend.